**Choosing the streaming threads once for a Java Claude client**

An application that wants its asynchronous Claude API streams handled on its own executor doesn't have to pass that executor to every `subscribe()` call. The Anthropic Java SDK takes a client-wide setting at build time. Start from `AnthropicOkHttpClient.builder()`, load the configuration with `fromEnv()`, and hand the executor to `streamHandlerExecutor` before `build()`.

```java
AnthropicClient client = AnthropicOkHttpClient.builder()
    .fromEnv()
    .streamHandlerExecutor(Executors.newFixedThreadPool(4))
    .build();
```

Without this setting, async streaming runs on a cached thread pool dedicated to the client.